**Will `zip=10001` turn into a number during an MCP Inspector load test?**

*My tool declares `zip` as a string. I know a bare placeholder like `{{seq}}` gets sent as a number under `--load`, and I'm worried plain digits get the same treatment.*

They don't. A `--tool-arg` value with no placeholder is typed by the tool's `inputSchema`, the schema that declares each argument's type, exactly as in a single `tools/call`. Because your property is string-typed, it receives `"10001"`:

```bash
mcp-inspector --cli <server> --method tools/call --tool-name lookup \
  --tool-arg zip=10001 --load --load-requests 1000
```

The number rule you mention covers values that are exactly one numeric placeholder, like `page={{rand:1-50}}`. A literal value is typed the same way with or without `--load`.